Sofia's help-desk app, written in C#, turns API failures into readable notes for its operators by way of a lookup table. Lately some failures land in the catch-all row, and she wants to know which entries are missing.

The Anthropic C# SDK added several API error codes in its mid-to-late December 2026 releases:

- Version 13.21.0 (2026-12-14) added `mcp_server_name_invalid`.
- Version 13.23.0 (2026-12-18) added `organization_mcp_servers_disabled`, `organization_media_urls_disabled` and `schema_compilation_rate_limit_exceeded`.
- Version 13.24.0 (2026-12-21) added `cmek_not_approved` to message creation.

An error code is the identifier that names a particular failure. Sofia updates the package to 13.24.0 or later, which includes all five, and gives each code its own row in the table, spelled exactly as above. She files `cmek_not_approved` under the part of the app that creates messages.